Marcus works in procurement, and a teammate has mentioned a ready-made bundle of routines that their organization hands out. He wants to get it, see what is inside the bundles he already has, and turn off one that he no longer uses.

Those bundles are plugins, which package skills and commands. In Claude Desktop connected to Claude for Government, Marcus handles all three jobs from the **Plugins** page, opened from the sidebar; earlier versions label that item **Customize**. The page lists the plugins already installed. Opening one shows its skills, each of which teaches Claude a single task, and lets him switch the plugin on or off.

To add the new one, he stays on the same page, looks through what his organization offers, and installs the plugins he wants. If the one his teammate described is absent, he asks his organization's owner.